**My MCP server gets HTTP requests where the version in the header differs from the one in the body. I figured the header wins and I carry on. Right?**

Neither value wins, and the request is rejected. Under SEP-2575 ("Make MCP Stateless", created 2025-06-18), a Model Context Protocol request over HTTP carries the version in two places: the `MCP-Protocol-Version` header and the `io.modelcontextprotocol/protocolVersion` key in the payload's `_meta` field. The header value MUST match the `_meta` value. When they differ, the server MUST return `400 Bad Request`, a rule for which the proposal points to SEP-2243.

A client sending `MCP-Protocol-Version: 2025-06-18` therefore has to put `2025-06-18` in `_meta` too. SEP-2575 is Final and kept as a historical record of the accepted design, so consult the current MCP specification for authoritative requirements.